Silence on a stream doesn't show that an agent has finished, yet a self-hosted Claude Managed Agents server can end the connection after 10 minutes of it. The agent may be busy that whole time. A client that has to follow such a session needs code for reconnecting. In the Python SDK, a stream opened with `client.beta.sessions.events.stream(session_id)` isn't reopened by a plain `for event in stream` loop.